# Code review: a wrapper script for the Claude Code Remote Control server

This script launches `claude remote-control`, the Claude Code server that lets claude.ai/code and the Claude app connect to sessions on the local machine.

```bash
claude --model "$MODEL" remote-control \
  --settings "$SETTINGS_JSON_STRING" \
  --permission-mode autoEdits \
  --sandbox
```

**Line 1, `--model` before the subcommand.** Global `claude` flags placed ahead of `remote-control` are not carried over to the sessions that the server creates, whether a person types them or a wrapper adds them. With `--model` or `--verbose` the server still starts, so the mistake is easy to miss. Some flags are tolerated like this, and any other flag in that position keeps the server from starting.

**Line 2, `--settings`.** The placement after `remote-control` is correct, but the value is wrong. The flag expects the path of a JSON settings file and not a JSON string. The file applies to the server's sessions at the same precedence as `claude --settings`, and the flag requires Claude Code v2.1.321 or later.

**Line 3, `--permission-mode`.** The author meant `acceptEdits`. An unrecognized mode halts the server at startup and prints the valid modes. The value `manual` is also accepted, as an alias for `default`.

**Line 4, `--sandbox`.** Both `--sandbox` and `--no-sandbox` were removed in v2.1.300, and passing either makes the server exit with an error. Sandboxing for the server's sessions is turned on in a settings file.

Revised version, with sandboxing enabled inside the file:

```bash
claude remote-control \
  --settings ./remote-settings.json \
  --permission-mode acceptEdits
```